# Troubleshooting next-steps: missing or unexpected suggestions

These questions cover the next-steps plugin in the anthropics/claude-plugins-community repository, which suggests follow-up prompts after a turn.

**Nothing shows up at all. Is the surface the reason?**
It can be. next-steps draws its suggestions only in the terminal, and on any other surface it displays nothing.

**Suggestions appear after some answers but not after brief ones. Why?**
The `minAnswerChars` option is responsible. It defaults to `80`, and answers shorter than its value are skipped.

**The plugin used to load and no longer does. What changed?**
One possible cause is the repository's status. anthropics/claude-plugins-community is deprecated and will be archived and then deleted. Its README warns that plugins installed from that marketplace may stop loading, and it tells users to find plugins at claude.ai/plugins and install them again from there.

**How does a suggestion know about my slash commands?**
The plugin asks a fork of the session for likely next prompts, and it adds the results of `$.command.list` to that question. Those results are the session's skills and slash commands, covering plugin, user and MCP ones with their descriptions. This is how a suggestion can read `/skill arguments`. The `suggestSkills` option, `true` by default, is what tells the suggester which skills and slash commands exist in the session.

**Will it offer a command that I don't have?**
No. Any suggestion naming a command that is absent from the session is dropped.